A spreadsheet titled "keys to request" has fourteen rows, one for each brewery taproom that uses a Claude-powered inventory helper. Every taproom is a child organization, and the developer assumes that checking each one's tamper-evident record of access events means collecting fourteen credentials.

The spreadsheet is unnecessary. The record is the Access Transparency transparency log, an append-only, signed log of Access Transparency events that is in beta and available to eligible customers. A single parent-organization key reads a child's log through the Compliance API by passing `organization_id`, using the same key and scope as the Activity Feed. The condition is enrollment: the parent key reaches only child organizations that are enrolled. One key still means several verifications, because each child has its own log, origin and saved checkpoint (a signed statement that commits to the log's entries so far). Each taproom is verified separately, with its own state.